Farah is preparing a commercial AWS account so a customer support department can use Claude Desktop on 3P with Amazon Bedrock. She is drafting a ticket to give all forty agents AWS Marketplace permissions, assuming each must accept the model terms.

The ticket isn't needed, because end users don't need the AWS Marketplace permissions. Farah enables each model herself. In the Amazon Bedrock console for the chosen region, she goes to the **Model catalog**, selects a Claude model, and submits the use case details if AWS asks for them. Then she sends one request to each model, for example from the console's playground. That first request accepts the model's end user license agreement, and AWS enables the model for everyone in the account.